The `allowed-tools` line in the frontmatter (the settings block at the top of the command file) of `/code-review`, the command of Anthropic's code-review plugin in anthropics/claude-plugins-official, lists seven gh CLI commands run through Bash and one MCP tool for inline comments. Nothing else is on the list. The command's notes also direct Claude to interact with GitHub through the gh CLI and not to use web fetch.

```yaml
allowed-tools: Bash(gh issue view:*), Bash(gh search:*), Bash(gh issue list:*), Bash(gh pr comment:*), Bash(gh pr diff:*), Bash(gh pr view:*), Bash(gh pr list:*), mcp__github_inline_comment__create_inline_comment
```